An agency runs a Ruby job runner that produces weekly marketing summaries with Claude Managed Agents. The runner looks up which key belongs to each job at run time, so whatever credentials sit in the process environment may be the wrong ones.

For this case the Anthropic Ruby SDK accepts a key directly through the `api_key:` argument of the client constructor:

```ruby
require "anthropic"

client = Anthropic::Client.new(api_key: "your-api-key")
```

In the runner, the looked-up value takes the place of the placeholder string. The explicit argument is meant only for situations where a specific key must be injected, as it must be here. When no such need exists, and particularly in local development, the preferred form is `Anthropic::Client.new` with no arguments, which resolves `ANTHROPIC_API_KEY`, or `ANTHROPIC_AUTH_TOKEN`, or an `ant auth login` profile from the environment. A real key should not be hardcoded into the program.